**Planning a long research agent on the Claude Messages API, phase by phase**

Consider an agent that sorts incoming links, then reads the useful ones and reasons about conflicting findings over many tool calls. Three planning questions arise.

*How hard should each phase work?* Effort, the setting for how many tokens Claude spends on a response, should follow the task. Sorting links is simple and speed-sensitive, so `low` is a candidate that can bring down latency and cost significantly. Reconciling contradictory findings is complex reasoning, which benefits from a higher level, as agentic coding does. These choices remain hypotheses until tested: effort affects task types differently, so each phase is evaluated on the agent's own workload before it is deployed.

*How does the level change between phases?* If both phases share one conversation, two mechanisms exist. A per-message effort change preserves the prompt cache and requires a model that supports it; Claude Sonnet 5.5 does on supported platforms, using adaptive thinking, the mode where Claude determines when and how much to think. Sending a different top-level `output_config.effort` on the next request also switches the level, but it can invalidate the cache partly or entirely.

*What guides spending over the whole run?* Task budgets address this question. A task budget gives Claude a token budget for the full agentic loop, which helps the model self-regulate on long agentic tasks. The budget is advisory.